Four choices describe which tools' results may supply URLs to `web_fetch` on a Managed Agents agent on Amazon Bedrock: every tool, every tool but those listed, no tool, or just those listed. The Anthropic Terraform provider models them as the optional nested attributes `all`, `except`, `none` and `only`. The same four appear in two places on `anthropic_beta_bedrock_agent`: `web_fetch.url_sources.client_tool_results`, for custom tools, and `web_fetch.url_sources.server_tool_results`, for `web_search` and `web_fetch`.

```terraform
url_sources = {
  client_tool_results = { none = {} }
  server_tool_results = {
    only = { tools = [{ name = "web_fetch" }] }
  }
}
```